**How does Cognition keep Devin from drifting on long jobs? And what used to go wrong with older models?**

Scott Wu, Cognition's CEO, told Anthropic that an autonomous agent has to stay focused over long horizons without drifting, and that a lot of Cognition's engineering work goes into trajectory monitoring. He defined that as detecting when an agent is going off track and steering it back. As for older models, Wu said that before today's frontier models the primary failure mode was consistency. Some trajectories would work, but output quality degraded over long contexts and variance was high, so in his account it wasn't reliable enough to trust autonomously.